When an AI use case may go ahead only with conditions, the team needs to see what must be done, who owns each item, and whose sign-off is needed. A table headed `| Requirement | Owner | Done? |` lists the conditions, a governance tier (Standard, Elevated or High, taken from the team's practice profile) places the use case, and an approval path names the people who sign off at that tier. Together these appear in the CONDITIONAL output of the ai-governance-legal plugin's use-case-triage skill, in anthropics/claude-for-legal.